`thinking.type` set to "enabled", combined with `budget_tokens`, switches on extended thinking, the manual mode of earlier Claude models. Claude Opus 4.6 and Claude Sonnet 4.6 treat this mode as deprecated, and later models do not accept it. The latest models use adaptive thinking instead: the model decides how much to think, and effort steers that decision. On Claude Fable 5.2, Claude Opus 5.6 and Claude Sonnet 5.6 adaptive thinking is always on. Claude Haiku 5.5 also uses adaptive thinking.